**I'm moving our batch listing to `client.async()` in the Anthropic Java SDK. What types come back, and how do I read the items?**

The list call, `client.async().messages().batches().list()`, returns a `CompletableFuture<BatchListPageAsync>`. Once the page arrives, its `autoPager()` method gives you an `AsyncStreamResponse`, and you consume that by calling `subscribe` with a callback that receives each batch:

```java
import com.anthropic.models.messages.batches.BatchListPageAsync;
import java.util.concurrent.CompletableFuture;

CompletableFuture<BatchListPageAsync> pageFuture = client.async().messages().batches().list();

pageFuture.thenAccept(page -> page.autoPager().subscribe(batch -> {
    IO.println(batch);
}));
```

As with the synchronous client, the pager covers results from all pages and fetches more when it needs them. Swap `IO.println` for `System.out.println` on a JDK before 25.